**As far as I can tell `fromEnv()` returns a finished client, so there's nowhere to chain `.apiKey(...)` onto it. Am I missing something in the Anthropic Java SDK?**

You're looking at the static form, `AnthropicOkHttpClient.fromEnv()`, which does return a finished `AnthropicClient`. The Anthropic Java SDK has a second form: `fromEnv()` is also a method on the client builder, and there you can keep chaining.

```java
import com.anthropic.client.AnthropicClient;
import com.anthropic.client.okhttp.AnthropicOkHttpClient;

AnthropicClient client = AnthropicOkHttpClient.builder()
    .fromEnv()
    .apiKey("my-anthropic-api-key")
    .build();
```

Here `.fromEnv()` loads configuration from system properties (such as `anthropic.baseUrl`) or environment variables (such as `ANTHROPIC_BASE_URL`). The `.apiKey(...)` call then sets the API key in code, and `.build()` produces the client. Start from `builder()` whenever you want external configuration and a key supplied by your program in the same client.